**Restart or `docker compose up -d` after moving to another provider**

After you write a provider's settings into the settings file of a self-hosted Claude Managed Agents server and hand over its credential, the change has to be loaded before you check the provider. Restarting the servers normally does that. A Docker Compose install is different when the credential went into `docker-compose.yml` or `.env`: those two files aren't read again on a restart. In that case the command to use in place of the restart is `docker compose up -d`.